When a user hands over a new task in the middle of a session, a long-running Claude Code agent following Anthropic's example conventions is supposed to record it in the progress file `PROGRESS.md` and complete what it was already doing. Each session covers exactly one item from that file, and an item counts as finished once tests pass and the screenshot is verified. The CLAUDE.md in the GitHub repository anthropics/cwc-long-running-agents calls this rule "One feature at a time".